A hospital network's engineering lead wants her developers to run Claude Code in the cloud instead of only on their laptops, and to have some jobs run on a schedule. The organization is on Claude Enterprise, handles protected health information (PHI), and has a Business Associate Agreement (BAA) with Anthropic.

The setting that allows this is the unified HIPAA configuration. Once the Primary Owner has applied it, an Owner can turn on Claude Code cloud sessions, cloud scheduled tasks, and Remote Control. Applying the configuration doesn't turn these features on. The BAA covers each one only after the unified configuration is applied and an Owner has that feature turned on. Under the earlier HIPAA configuration for Claude Code (local mode) and Cowork (local mode), none of the three is available, so her first step is confirming which configuration the organization has.